Details on cable design, material choices and the original environmental considerations behind Lake Tahoe's lead cables were buried in 1920s Bell Systems technical papers. Searching them, organizer Evan Dreyer said, was like "looking for a needle in a haystack," because the documents were extremely long, complex and worded in ways modern readers don't find intuitive. Anthropic's case study reports that Claude processed the papers and drew out that information for Dreyer's group, the Tahoe Lead Removal Project.